Tom, a finance director, has to approve or reject a request from his technology group to adopt an AI coding tool. He asks a simple question: has anyone put numbers on the benefit, using data and systems as complicated as those in his company?

According to Anthropic, the live demonstrations in its webinar "Claude Code in Financial Services: From Analyzing Data to Modernizing Legacy Systems" show real examples of Claude Code tackling complex financial datasets and system architectures. Anthropic says these examples come with quantified improvements in two measures: migration speed and code efficiency. Tom can watch the on-demand webinar to see those examples and weigh them against his group's request, keeping in mind that the claim comes from Anthropic. Its technical leaders and internal finance team present the session.